**How to translate project files with Claude and General Translation**

These steps use the General Translation connector, which links Claude to projects on General Translation, an AI localization platform for software teams.

1. **Connect the account.** Add the connector to Claude, sign in with your General Translation account, and approve the access Claude gets. Claude can reach only the organizations and projects that your account can reach.

2. **Choose where the work goes.** Claude can manage a project's branches, file versions and tags. The project and branch tools include `get_project`, `create_project`, `list_branches`, `create_branch` and `list_branch_files`.

3. **Upload the source files.** Ask Claude to upload the files to be translated. The connector's upload tools are named `create_file_uploads` and `create_asset_uploads`. Expect a confirmation request before any tool that changes files or publishes content runs.

4. **Queue the translations.** Claude queues translations into the project's locales, meaning the target languages or regions set for that project.

5. **Follow progress.** Ask Claude how the translations are coming along. `get_job` and `get_file_status` are among the connector's file and job tools.

6. **Collect the results.** Claude can download the translated files or review them, and the file tools also include `get_file_content`.

When you only need a piece of text translated, steps 3 to 6 are not the only route: the connector also lets Claude translate text on the spot in the conversation.